**`vault_ids` on `sessions.create` (Claude Managed Agents, Python SDK)**

`vault_ids` attaches vaults, the per-user credential containers, to a Managed Agents session. Pass `vault_ids=[vault.id]` on `client.beta.sessions.create`, and on every tool call the API looks up the credential with the matching Model Context Protocol (MCP) server URL. The agent never sees the token itself. Credential wiring happens at session creation time, so the agent definition just lists the MCP server as usual. The `env`, `agent` and `vault` objects below were created beforehand.

```python
session = client.beta.sessions.create(
    environment_id=env.id,
    agent={"type": "agent", "id": agent.id, "version": agent.version},
    vault_ids=[vault.id],
    title="Operate demo",
)
```